Back when a car-wash chain's loyalty assistant had a single data connection, the instruction "use bigquery_schema" seemed clear enough. The developer is about to plug in several more outside services and asks whether the old wording needs attention.

It does. Each connection is an MCP (Model Context Protocol) server, and the instructions are an Agent Skill. A tool name with no server prefix can leave Claude unable to locate the tool, and the risk is greatest when multiple MCP servers are available, which is exactly the setup he is moving to. The fully qualified format, `ServerName:tool_name`, settles which server is meant:

```markdown
Use the BigQuery:bigquery_schema tool to retrieve table schemas.
```

Here `BigQuery` names the server and `bigquery_schema` names the tool within it. Qualified names belong in a Skill at all times, including when only one server is connected.